"Here's your key; we proxy to Microsoft Foundry," says the message Lucía gets from her hospital software vendor's infrastructure team. She is a QA automation engineer and needs to know where the key goes in Claude Code.

The proxy is an LLM gateway, which sits between Claude Code and the model provider. Because the team named Foundry, she sets three variables, using her real URL and key. In Bash or Zsh:

```bash
export ANTHROPIC_FOUNDRY_BASE_URL=https://llm-gateway.example.com/foundry
export ANTHROPIC_FOUNDRY_API_KEY=sk-gateway-key
export CLAUDE_CODE_USE_FOUNDRY=1
```

The gateway's credential belongs in `ANTHROPIC_FOUNDRY_API_KEY`, and Claude Code sends it to the gateway as the `x-api-key` header. This differs from the Amazon Bedrock, Google Cloud's Agent Platform, and Claude Platform on AWS setups, where a gateway token goes in `ANTHROPIC_AUTH_TOKEN`. A Foundry gateway that expects a bearer token can take `ANTHROPIC_FOUNDRY_AUTH_TOKEN` instead.